Before a DCF model, an investment committee memo, or any other AI-generated financial analysis informs a decision, qualified professionals should always review it. That holds whether the analysis was produced in Claude or in Claude Code, the two products across which Anthropic's open-source financial services plugins work.